A procurement manager comparing AI consultancies notices that one of them, which builds agents on big cloud platforms, also works with two data companies. She asks why a firm would need both kinds of tie.

The firm is Quantium, an AI and data analytics company headquartered in Australia, and the two companies are Snowflake and Databricks. Justin Spratt of Quantium gave the reason in a Claude Enterprise customer Q&A with Anthropic. The more sophisticated digital-native customers Quantium serves treat the agent layer as a choice separable from infrastructure, and "That's where data-platform partnerships matter," he said. Quantium has its Snowflake and Databricks relationship for that reason. In Spratt's assessment, their governance layer and pipelines are strong, and for those customers data governance is a gating issue.